**How do I find out that something went wrong in a Managed Agents session?**

*My Python loop only handles `agent.message`, so I have no visibility into failures.*

A Claude Managed Agents session (beta) reports errors with the `session.error` event, so add a branch for that type. In the Python SDK, the text is at `event.error.message`. Guard against a missing `error` before reading it. With `stream` as your open session event stream:

```python
for event in stream:
    match event.type:
        case "session.error":
            error_message = event.error.message if event.error else "unknown"
            print(f"\n[Error: {error_message}]")
            break
```

The conditional falls back to `"unknown"` when `event.error` is absent, and `break` stops reading the stream after the error is printed.